**Q: `pulse_compute.py` just exited with code 2. What does that mean, and can I keep any of what it produced?**

Exit 2 means that a subtotal did not reconcile. `pulse_compute.py`, the compute engine of the morning-plant-pulse skill in the Claude for Manufacturing plugin, prints a short summary when it runs, and in this case it also lists the failed checks. On exit 2, nothing that the engine wrote is used. The only exception is the `safety:` lines that it printed, which carry the machine lockout information.

Those lines can also be requested alone. The `--safety-only` flag goes in place of `--out`, prints the `safety:` lines and writes nothing. The plugin's `daily-production-report` skill runs the engine this way.